Courtroom5 offers an MCP connector for Claude, a link between Claude and outside software, that provides legal guidance to the roughly 80% of civil litigants who appear in court without an attorney. It covers jurisdiction-aware case intake, deadline calculation, and next-step guidance across all 50 states. In Anthropic's legal industry announcement, Courtroom5 CEO and co-founder Sonja Ebron said: "Most people don't know they have legal rights until it's too late to use them. Claude can now meet them where they are — in the moment they're scared and searching for answers."